Don't take the whole stack down when you prepare self-hosted Claude Managed Agents on Docker Compose for an upgrade, since the backup that follows needs its database. From the old Compose directory, stop only the sandboxes with `docker compose stop sandbox`, or use this form if you run the egress gateway:

```bash
docker compose stop sandbox cma-egress
```

Give idle sandboxes time to save memory store files first. That pause is 2 minutes by default, and in general it's 1 minute longer than `CMA_SANDBOX_MAX_IDLE` in the old `.env`.